**Three inputs for generating a synthetic test case**

Producing made-up test values for a prompt template takes three things in the Claude Cookbook's Python notebook on synthetic test data: the template itself, any examples collected so far, and a plan for the values. On the first run, the example list can be empty and the plan can be `None`. All three go to the notebook's own helper function, `get_test_data`, and Claude's output comes back as text that the notebook keeps in `result`.

```python
planning_text = None
USER_EXAMPLES = []
result = get_test_data(prompt_template, USER_EXAMPLES, planning_text)
```